**Turning MCP tool list caching on or off in Claude Code**

Whether Claude Code reuses a remote Model Context Protocol (MCP) server's tool list from a previous session depends on version and account. The discovery cache exists from v2.1.221 and was on by default before v2.1.238. It is now off by default, except for accounts that a gradual rollout has reached. To exclude only one server, give its configuration a `discoveryCache` field with the value `false`. To decide for the cache as a whole, use `MCP_DISCOVERY_CACHE`:

```
MCP_DISCOVERY_CACHE=1   # turn the cache on
MCP_DISCOVERY_CACHE=0   # opt out of the rollout
```